**Q: I assume the Optimization Function Selection skill in Anthropic's bio-research plugin rates cryo-EM tomography as low impact, since so few labs can use it. Correct?**

No, the skill rates it as high impact. Cryo-EM tomography does score LOW on breadth of use under the technology development framework, but it scores VERY HIGH on criticality, and the skill's assessment reads "Extreme criticality for niche = high impact." A technique that a specialized community depends on can matter a great deal without being widespread. The skill also suggests how to describe the technique to others: "Enables 3D visualization of molecular machines in native cellular context." The verb "enables" is one of the words that the skill associates with technology projects.